**Archive and Delete: what each one leaves behind**

Archive leaves a Claude Managed Agents session in place and turns it read-only. Delete leaves nothing: the session, its event history, its container (the isolated compute instance where tools execute) and its checkpoints are all permanently removed. Neither operation has an undo. An archived session cannot return to a writable state, and a deleted session cannot be restored.